**When Claude's search looks like `get_.*_data`**

A search input such as `{"pattern": "get_.*_data"}` is a regular expression and not a sentence. Claude 4.5 and later models produce inputs of this form when they hunt for tools using Python `re.search()` syntax, with upper and lower case treated alike and a ceiling of 200 characters per pattern. The behavior comes from the regex variant of the Claude API's tool search tool, switched on by placing this object in the request's `tools` array:

```json
{
  "type": "tool_search_tool_regex_20251119",
  "name": "tool_search_tool_regex"
}
```